**Why does the async tools feature need a special "wait" tool at all?**

I'm new to async tools on the Claude Messages API. If my app sends the slow result later anyway, what is the wait tool for?

It covers the moment when Claude has run out of things to do. With async tools, your application answers a slow custom tool call with a `tool_result` whose `status` is `"running"` and delivers the outcome later. If Claude has nothing else to do or say until that outcome arrives, it calls `wait`. Lacking that option, Claude would have two poor choices: check on the work over and over, or end its turn with nothing to say. Your application answers the `wait` call, so the waiting itself happens on your side. Claude Opus 4.8 and newer models support async tools.